**Glossary of context management terms for Claude Platform**

**Adaptive thinking.** A mode in which Claude decides dynamically how much to think. One request may consume few thinking tokens and the next many, so an application can't treat thinking as a constant when it tracks space.

**Context window capacity.** The number of tokens a model can hold for one request. Most Claude models offer 1M tokens, and some offer 200k. This space is shared: it has to contain the conversation history as well as the new output that Claude generates. On a 200k-token model, a history of 190,000 tokens leaves about 10,000 tokens for the response.

**Server-side compaction.** The primary context management strategy on the Claude API for long-running conversations and agentic workflows. It is the first feature to consider when a growing conversation approaches the context window limit.

**Thinking block clearing.** The feature that overrides how a model treats thinking blocks from previous assistant turns. Some models, such as Claude Sonnet 4.6, keep these blocks by default, while others, such as Claude Haiku 4.5, have them stripped by the API. Thinking block clearing changes the default in either direction.

**Token counting API.** The tool for estimating the tokens of a request before it is sent. It answers the question "how large will this be?" ahead of time.

**`usage` field.** The part of every Claude API response that reports what the request consumed. It gives the figures after the request has run, whereas the token counting API gives an estimate beforehand.